**Agent-invoked versus session-start package launches**

A package invocation in a plugin's `skills/`, `commands/` or `agents/` markdown is run by the agent and passes through a permission gate. An MCP server declared with a package runner such as `npx` launches automatically when the session starts. Because these two cases have different trust shapes, the markdown invocations are intentionally left out of scope by the static pin check of scan-plugins, the GitHub Action in anthropics/claude-plugins-community that flags floating package specs on MCP servers.